# The Final Assembly Step of the clinical-trial-protocol Skill

Anthropic's GitHub repository anthropics/healthcare contains a healthcare plugin, and within it a Claude Code skill named clinical-trial-protocol that drafts protocols for medical device or drug trials. The skill writes its intermediate work to files in a `waypoints/` folder. Its last subskill, Step 5, is titled "Concatenate Final Protocol" and is defined in `references/05-concatenate-protocol.md`.

Step 5 generates no new protocol content. It takes what Steps 2, 3 and 4 wrote and joins it into one complete markdown document. Those earlier steps divide the 12 protocol sections unevenly. Step 2 produces `02_protocol_foundation.md`, which carries Sections 1-6. Step 3 produces `03_protocol_intervention.md`, which carries only Sections 7-8. Step 4 produces `04_protocol_operations.md`, which carries Sections 9-12.

Five files must be present before assembly begins. Three are the markdown files just named, all under `waypoints/`. The other two are JSON records: `waypoints/intervention_metadata.json` and `waypoints/02_protocol_metadata.json`. The second of these has a condition attached, since it must show `step_4_status: "completed"`.

The subskill itself proceeds in five stages:

1. It verifies that the prerequisites are in place.
2. It concatenates the three markdown files.
3. It verifies the complete protocol.
4. It updates the metadata.
5. It displays a completion summary.

These five stages are internal to Step 5 and are separate from the numbered steps of the overall skill.